**One rule for a family of tools, and an old line that woke up**

Dana lists every Outlook tool by name in her configuration and would rather write a single pattern. A predecessor also left a pattern entry in the file that she has never examined.

In third-party (3P) deployments, Claude Desktop v1.20186.0 (2026-07-09) added `*` wildcard matching for managed MCP `toolPolicy` keys, which name the MCP (Model Context Protocol) tools a policy applies to. A partial wildcard key such as `"outlook_*"` can cover the matching tools together.

The release carried a consequence for existing configurations: partial wildcard keys already present took effect. That included any `allow` wildcards, which pre-approve the tools they match. Dana should review the leftover entry for this reason. Exact keys and the standalone `"*"` key behave as before.